Cost and usage reporting in the Claude Console has a current limitation: it is not possible to break down usage or cost by individual users. The Usage page (platform.claude.com/usage) can be filtered by Workspace, model, month or day, and API key. The Cost page (platform.claude.com/cost) can be filtered by Workspace, model, and month. Neither page currently offers a per-user breakdown.